**When two instructions disagree, which one does Claude follow?**

Imagine that a recipe app instructs Claude Sonnet 5.6 to give metric quantities, and the person chatting then asks for cups and ounces. The outcome depends on how the app delivered its rule through the Messages API. Sent as an ordinary user turn, the rule would be followed, but it would carry only the end user's standing, with no priority over the later request. Sent with operator authority, it takes precedence in the conflict. That authority belongs to messages whose `role` is `"system"`, which Claude reads as coming from the application operator.